**Invite links for Claude Team and Enterprise organizations**

An invite link is a shared link that lets teammates join a Claude organization directly, so an admin does not have to send each person an individual email invitation. It is a feature of Team and Enterprise plans. Anyone with the Admin role or above can generate the organization's link, copy it, disable it and regenerate it.

The starting state depends on the kind of organization:

| Organization | Invite links |
|---|---|
| New Team plan organization | Enabled by default |
| Enterprise plan without single sign-on (SSO) | Disabled by default |
| SSO organization | Not available |

Holding the link is not enough to get in. Claude accepts only people whose email address is on the organization's allowed domains list. Everyone else sees an error, and a person who thinks the error is mistaken should contact their admin.

A link also has a limited life. It expires automatically 90 days after it was created, and at that point an admin has to regenerate it so that prospective members can use it.

Admins have two ways to end a link earlier. Disabling takes effect immediately and invalidates all existing links, and nobody can join by link until the feature is re-enabled. Regenerating produces a new link and immediately invalidates the previous one. In both cases the old link stops working for the people who hold it, and they need to ask their admin for a new one.